**Enterprise Data Controls: separate sign-up or bundled?**

Bundled, on Claude Platform. The terms an organization accepts are the EFS and Enterprise Data Controls terms, and accepting them grants Enterprise Frontier Safeguards (EFS) and Enterprise Data Controls together. EFS, which is in beta, is Zero Data Retention with Sealed Safety Data stored in your own bucket. Enterprise Data Controls lets you use a customer-managed key or switch off Anthropic Human Review on Anthropic-managed storage.

An Organization Admin accepts the terms from the Programs page in the Claude Console after Anthropic confirms that the organization is eligible. Accepting them gives EFS access only to organizations that don't process protected health information (PHI), and a Business Associate Agreement with Anthropic doesn't change that.